**Publishing skill metadata that hosts can verify**

Hosts compare the files an MCP server returns against the metadata that server published, so the two have to agree. For this to work, the server drops no frontmatter field, leaves no file out of the list, and derives sizes and digests from the same bytes it sends. Skills whose resources are declared `"dynamic"` are the exception. In the MCP Skills extension, these are mandatory server requirements for frontmatter and manifests.